**Why are there two lists in the evaluator-optimizer `loop`? They look redundant to me.**

They serve different readers. In the Python `loop` function of the Claude Cookbook's evaluator-optimizer recipe (December 2024), where one LLM call generates and another evaluates, both lists grow after every generation:

```python
memory.append(result)
chain_of_thought.append({"thoughts": thoughts, "result": result})
```

`memory` stores only the generated results. It is used to show the generator its previous attempts when it retries. `chain_of_thought` stores one dict per attempt, pairing the generator's stated thinking with the result of that attempt. That second list is for the caller: once the evaluator says PASS, the function runs `return result, chain_of_thought`, so you receive the final answer and the history of attempts. `memory` is not returned.